**400 after guessing a newer fallback beta date**

*I figured any recent date would work after `server-side-fallback-`, so I bumped it. Now my Claude API call returns a 400. What's allowed?*

Only two values are valid, and which ones you may use depends on the shape of the `fallbacks` parameter (the beta option that re-runs a refused request on another model):

| Form | Accepted beta |
|---|---|
| Array, such as `fallbacks: [{ model: "claude-opus-4-8" }]` | `server-side-fallback-2026-06-01` or `server-side-fallback-2026-07-01` |
| Scalar, `fallbacks: "default"` | `server-side-fallback-2026-07-01` only |

Any other `server-side-fallback-*` value returns a 400, which explains your error. Since `server-side-fallback-2026-07-01` works with both forms, setting `betas: ["server-side-fallback-2026-07-01"]` on `client.beta.messages.create` in the TypeScript SDK fixes it whichever form you send.